A People partner at a software company supports offices in London and California. For each hire she opens the team's standard outline, the manager's write-up, and the local time-off rules, then stitches them together by hand.

Claude can do the assembly through a skill, which is a saved set of instructions for one task. The example `/first-week-plan` skill in Claude Academy's HR tutorial builds the plan from three sources: the team's onboarding template, the hiring manager's notes, and the leave addendum for the new hire's location.

She keeps those files in a Claude project, where each new chat uses them, and names all three when asking Claude to create the skill. For each new hire, she replaces the manager's notes in the project before running it. Afterward she checks that the plan used the addendum for the right location.